**Worked example: building a file inventory from a Compliance API chat**

A Claude Enterprise reviewer fetches the chat "Product Requirements Discussion" through the Compliance API's Get chat messages endpoint and lists every file in it.

The user's message has one entry in `files`, the array for uploads and text attachments (images, documents, pasted text and the like) as stored by claude.ai:

```json
{
  "id": "claude_file_01UaT9wBcDfGhJkLmNpQrSv7",
  "filename": "dashboard_mockup_v1.pdf",
  "mime_type": "application/pdf",
  "size_bytes": 482133,
  "md5": "56367e4d2705cc9c025ad07424e944f0",
  "created_at": "2026-04-10T08:09:10Z"
}
```

The assistant's reply has two entries in `generated_files`, which lists files the assistant made through tool use:

| `id` | `filename` | `size_bytes` |
|---|---|---|
| `claude_gen_file_01TbR8wAcCeFhJkLnPqStUvX` | `requirements_summary.csv` | 2048 |
| `claude_file_01Qm7RzKdTgWnYbVx3HcLpE5` | `requirements_tracker.xlsx` | 18432 |

Both also carry `mime_type` and `md5`. In this response the generated entries have five fields (`id`, `filename`, `mime_type`, `size_bytes`, `md5`), while the upload has those five plus `created_at`.

The spreadsheet's ID begins with `claude_file_`, like the uploaded PDF's, yet it came from `generated_files` and is therefore downloaded through the content endpoint for generated files. For content and metadata requests, an ID is opaque and its origin picks the endpoint; the prefix counts only when deleting files that Claude gave a user. The inventory accordingly records the originating array beside each ID.

A general inventory should read `files` on assistant messages too, since files that Claude gave the user from a session in the cloud can be listed there.